**When did the Model Hardware Standard come out, and can anyone use it?**

Anthropic's Claude changelog announced on Aug 27, 2026 that the Model Hardware Standard (MHS) was available as a research preview. The entry carried the Beta label and was filed under the Engineering department. Use was not open to everyone at that point: access to MHS was by application. MHS is a shared specification for AI agents to safely operate lab and manufacturing devices, and the preview opened to a first group of scientific research labs and advanced manufacturers.